Victor inherited a support tool from a colleague who left. After the tool removes an item from an agent session, it reads `id` from the reply. Victor notices a second field with an identical value and wonders which one to trust.

The reply is a `BetaManagedAgentsDeleteSessionResource` object, returned by the Claude API's beta Delete Session Resource endpoint for Managed Agents. Its `id` field is deprecated, and code should read `session_resource_id` instead:

```json
{
  "id": "sesrsc_011CZkZBJq5dWxk9fVLNcPht",
  "session_resource_id": "sesrsc_011CZkZBJq5dWxk9fVLNcPht",
  "type": "session_resource_deleted"
}
```

The two fields do not point at different things: `id` always has the same value as `session_resource_id`, the ID of the deleted session resource. Victor can therefore swap the field name in the tool without converting any IDs it has already stored.